Back from a long break, hobbyist programmer Felix tries to push a new version of his Model Context Protocol (MCP) server's listing. The command stops with "Invalid or expired Registry JWT token", and he starts hunting through `server.json` for a typo.

The message concerns his login, so the remedy is to authenticate with the MCP Registry again. The Registry, currently in preview, requires authentication before publishing. Since Felix uses GitHub-based authentication, he reruns the login command and then retries:

```bash
mcp-publisher login github
mcp-publisher publish
```

The login step prints a link, `https://github.com/login/device`, and a code such as `ABCD-1234`. Felix opens the link, enters the code shown in his own terminal and authorizes the application. Once the terminal shows "✓ Successfully logged in", he can publish again.